An employee left a laptop on a train, and Marcus, the organization's administrator, wants that person logged out on every device. He would like his Python admin script to do it.

Version 2.6.0 of the Anthropic Python SDK, released on 2026-11-05, added support for signing organization members out everywhere. Marcus needs 2.6.0 or later in his script's environment to use it. The same release added two sets of errors that his script may want to recognize: error codes for External Key validation failures, and an error code for ramp limit errors. If his environment is still on 2.5.0 (2026-11-04), it is one release short of all three additions.